Splitting by part is the approach for work larger than one Claude context window: each part gets one session or one subagent. Anthropic compared both forms on its internal defect-search benchmark. A Claude Opus 5.5 orchestrator with Claude Sonnet 5.5 subagents scored about the same as one Claude Opus 5.5 session per part at default effort, for about a third less. Swapping in Claude Fable 5.2 as the orchestrator cost 19% more than Claude Opus 5.5 in that role, with about the same score.